The Code with Claude Code of Conduct includes a list of items prohibited at the 2026 conference. Weapons of any kind are on it, replicas included, along with firearms or any device designed to launch a projectile, explosives, fireworks and hazardous materials. The list also covers stun guns, Tasers, mace, pepper spray and similar devices; illegal substances or drug-related items; alcohol not purchased or served by the venue; aerosol containers such as spray paint or air horns; and laser pointers or laser-equipped devices.